**Listing, changing and re-enabling API keys**

To turn a disabled API key back on through the Claude API's beta Organization API, send `POST /v1/organizations/api_keys/{api_key_id}/enable`, the operation called Enable API Key. Changing a key uses the same path without the `/enable` suffix, `POST /v1/organizations/api_keys/{api_key_id}`, which is Update API Key. Getting the list of keys takes no key ID: the request `GET /v1/organizations/api_keys` is named List API Keys.